**Q: Code review flagged my request for "missing" `mid-conversation-tool-changes-2026-07-01`. It removes one tool by name and defines another in full, and I only send `inline-tools-2026-09-15`. Who's right?**

You are. On the Claude Messages API, the `inline-tools-2026-09-15` beta header enables both styles of mid-conversation tool change. One style is by reference, where a `tool_addition` or `tool_removal` block names a tool. The other is by value, where a `tool_addition` block carries a whole `tool_definition`. Adding `mid-conversation-tool-changes-2026-07-01` on top is unnecessary.

Check your platform, though. `inline-tools-2026-09-15` is accepted on the Claude API, Claude Platform on AWS, Claude Models on Google Cloud (Anthropic managed) and Microsoft Foundry. Amazon Bedrock and Claude Models on Google Cloud (Google managed) are listed only for `mid-conversation-tool-changes-2026-07-01`. Both headers are beta and apply to models that support mid-conversation system messages, such as `claude-opus-5-6`.